**`inferenceModels` with Amazon Bedrock**

`inferenceModels` takes a list of Amazon Bedrock inference-profile IDs when Claude Desktop on 3P (third-party inference) uses Amazon Bedrock as its provider. An example ID is:

```
us.anthropic.claude-sonnet-5
```

Whether the key is required depends on the credential. With a bearer token or a credential helper (an executable that prints a Bedrock bearer token at runtime), leaving it unset makes the app auto-discover available Claude models from the account. The other credential types require the list.